Deciding whether AI belongs in a real piece of creative work, at which points, and with what responsibilities is a question that Claude Academy's "AI Fluency for Creative Work" course takes up for one actual piece. The learner arrives at that decision already equipped with a practice put into words and explicit standards for evaluating work. Both were built in the lesson just before, on Description and Discernment.